Truncated tool input and malformed tool input look identical once a Claude stream has been accumulated in Java. The Anthropic Java SDK's `MessageAccumulator`, which builds the final message from stream events, returns either kind as an empty JSON object, `{}`. Running a tool straight from the accumulated message could thus mean running it with its arguments missing. Two checks come first: the input that the tool would receive, and the value of `stopReason()`.